**Q: Which code hosts does Claude's Code Review work with? I heard it only handles regular github.com repos.**

It covers more than that. Code Review, the pull request review feature for Claude Team and Enterprise plans, supports repositories hosted on GitHub, and that includes GitHub Enterprise Server and GitHub Enterprise Cloud with data residency.

The data residency variant has its own setup path. An Owner of the Claude organization follows the GitHub Enterprise Server admin setup and, during it, enters the enterprise's `ghe.com` hostname. So although the repositories are on GitHub Enterprise Cloud, the Enterprise Server procedure is the one to use.